New models arrive often, and their public scores reveal little about one scientist's own work. A personal benchmark fills that gap, because it shows within minutes whether a fresh release handles the scientist's tasks better, and it pairs with a decision made ahead of time about how to respond. AI Fluency for Scientists, the beta course on Claude Academy, has learners build one in "Set benchmarks for the progress that matters to you."